# Glossary for transparency log implementers

These terms apply to the Access Transparency transparency log, a beta Compliance API feature that follows the C2SP tlog-tiles format.

**Checkpoint.** A short signed statement that commits to every log entry so far through a Merkle tree hash.

**Hash tiles.** Static, cacheable files of hashes, and the log's primary interface. A tlog-tiles client that supports ECDSA note keys can compute inclusion and consistency proofs from them.

**Proof endpoints.** Endpoints that return proofs ready-made. They are a convenience, and a client working from hash tiles can skip them.

**Wrapper.** The thin layer a generic tlog-tiles client needs in order to reach this log. It sends the `x-api-key` and `anthropic-version` headers. With a parent-organization key, it also sends the `organization_id` parameter.

**Verifier key set.** The keys that checkpoint signatures are verified against. Earlier keys stay listed after a planned rotation, which keeps archived checkpoints verifiable. A verifier that holds the set locally fetches it again on meeting a signature whose key hash it does not hold.

**Pinned fingerprint.** A published key fingerprint fixed into your own verifier. A verifier that pins must receive the new fingerprint and its switch date before that date arrives.

**Saved checkpoint.** The starting point for an append-only proof. It remains valid across a planned rotation, because the proof does not depend on which key signed it.

**Leaf version.** The first byte of a leaf entry, identifying the set of fields that leaf commits to. One log can mix versions, and you do not track them event by event. Users of `axt-verify`, Anthropic's open-source verifier, need a release that rebuilds the newest version their log writes. An older release exits with status `1` on each event of a version it cannot rebuild, reporting a proof that does not reproduce the signed root hash.